The Commands section of the example CLAUDE.md in Claude Academy's AI-native SDLC playbook gives Claude Code exact commands, several with a usage note in parentheses. CLAUDE.md is the file Claude reads as every session starts, and this example covers an insurer's customer portal:

```markdown
## Commands
- Build: make build
- Test: make test (unit), make itest (integration, needs docker)
- Lint: make lint (runs in CI; fix before pushing)
- Run: make run (portal on :3000, claims-api on :8000)
```